The business-pulse skill in Anthropic's Small Business plugin tells Claude to fire all of its data calls in a single tool-call batch. A complete pulse, the report the skill assembles from connected tools, is typically 8–15 parallel calls. If one of the calls errors, the rest proceed normally, and the failed source is listed under "Sources unavailable" at the bottom of the pulse.